# Design note: validating a private plugin marketplace from a pipeline

**Context.** A team keeps its plugin marketplace in a private repository and wants each build checked. The organization is on Claude Enterprise and holds an Enterprise Admin API key. The Plugins API would not be available to a Claude Console organization or one with HIPAA readiness enabled.

**Endpoint.** Of the two endpoints that preview a synchronization, `POST /v1/organizations/plugin_marketplaces/validate_repository` reads only public GitHub repositories. The pipeline therefore uses `POST /v1/organizations/plugin_marketplaces/validate_archive`, which suits private repositories and other hosts. A preview connects nothing and stores nothing.

**Packaging.** The build zips the marketplace directory, at the archive root or in one folder, with DEFLATE or STORE compression and a size of at most 32 MB. The `multipart/form-data` request has exactly one part: `archive`, a file part with a file name. Build labels cannot travel as extra form fields, because no other field is accepted. In the Python SDK:

```python
import anthropic

client = anthropic.Anthropic()

with open("marketplace.zip", "rb") as archive:
    report = client.organization.plugin_marketplaces.validate_archive(archive=archive)

print(f"valid: {str(report.valid).lower()}")
```

**Key and throughput.** `read:plugins` suffices, and `write:plugins` also works. A key limited to `read:org_audit` or `read:compliance_org_data` cannot validate. Validations count as reads, and both endpoints together allow 10 a minute for the whole organization, so parallel builds draw on one allowance.

**Traceability.** The Activity Feed keeps no record of validations, so the pipeline saves each report. It also logs its own commit. For an archive, the report's `ref` is `null`, as it is for a commit SHA or for the default branch read when no branch was named. `commit_sha` normally gives the validated commit, but for an archive downloaded from a Git host it is whatever commit the host wrote in the ZIP comment field, if any, and it is not verified.